If a baseline and a later variant ran on different models, the gap between their scores would reflect the models and not the change being tested. Anthropic's single-agent-loop-kit skill avoids this by holding the model fixed: the exact model id goes into `PLAN.md` during the baseline step, and each variant runs on that same id. The skill calls this pinning the model.